**The `/artifacts` delete confirmation in Claude Code**

The delete confirmation in Claude Code's `/artifacts` command changed its keys in version 2.1.305, released on October 20, 2026. Pressing 1 or Enter keeps the artifact, pressing 2 deletes it, and Esc cancels. The `y` and `n` keys no longer answer the confirmation after that release.